# Troubleshooting: cost figures in Claude Code Review analytics

These entries cover the cost numbers on the analytics dashboard for Code Review, the Claude Code feature that reviews pull requests. The dashboard is at claude.ai/analytics/code-review and reports Code Review activity for the entire organization.

## The Code Review cost card shows no amount

**Cause:** A period other than the current month is selected. The **Code Review cost** card reports what Code Review has spent so far this month, and an amount appears on it only while the current month is the selection.

**Fix:** Select the current month. For spend in an earlier period, read your Anthropic bill.

## Repository breakdown costs don't match what the organization paid

**Cause:** The costs in the **Repository breakdown** table, which lists activity for each repository, are estimates with two limits. They are calculated at list price, so no discount or credit has been subtracted. They also include only the reviews that Claude posted on a pull request.

**Fix:** Treat the table's costs as list-price estimates and don't reconcile them against payments.

## The dashboard and the invoice disagree

**Cause:** This is possible without anything being broken. Cost figures in Code Review analytics can differ from the organization's invoice.

**Fix:** Take invoice-accurate spend from the Anthropic bill. Code Review is billed on token usage through usage credits, separately from the plan's included usage. Its costs land on the Anthropic bill even when the organization uses Amazon Bedrock, Google Cloud's Agent Platform, or Microsoft Foundry for other Claude Code features.